A Developer API key, the secret that code sends with each request to Claude APIs such as Messages, is the credential for hosts where Workload Identity Federation (WIF) isn't an option. WIF needs an identity provider, a service that gives a workload a signed token saying what it is. When the host supplies no such token, the code authenticates to the Claude API with a Developer API key instead.